**Q: New to running Claude Code plugin evals unattended. My cases have a `scaffold_script` that never runs, and there's a trust prompt in CI. Also, what about MCP servers?**

Three options of `claude plugin eval` (Claude Code v2.1.269 or later) address these.

* `--scaffold` runs each case's `scaffold_script`. It is off by default, which explains why your scripts aren't running.
* `--trust-plugin` skips the first-run trust prompt and is meant for CI. It is also off by default.
* `--mocks <mode>` controls the mocking of MCP servers. It takes `record` or `off`, and `record` is the default.

```bash
claude plugin eval --scaffold --trust-plugin --mocks off
```

An untrusted plugin directory is one of the failures that make the command exit `1`.